When members work with Cowork's features inside claude.ai chat, a setup called Chat and Cowork unified, their skill use is split into chat conversations and Cowork sessions. The Claude API's Get Skill Usage endpoint (Claude Enterprise plan, `read:analytics` key) reports the conversation count under `chat` and the session count under `sessions`:

```
chat_cowork_unified_metrics.chat.distinct_conversation_skill_used_count
chat_cowork_unified_metrics.sessions.distinct_session_skill_used_count
```

In date-range mode either value is an approximation (typical error <2%), and it is null if a distinct count cannot be computed. The parent object, `chat_cowork_unified_metrics`, is left out of responses where the unified feature is unavailable.